**Coaching plans in the Cloverleaf integration for Claude**

The Cloverleaf integration for Claude lets a user start an ongoing Cloverleaf coaching plan in one click. The plan's topic comes from the user's conversation with Claude. Cloverleaf, which turns a team's completed personality and strengths assessments into coaching, lists this among the integration's key features in the Claude marketplace, alongside colleague search and relationship dynamics.